**Q: Where does `mcp-publisher publish` actually send my server, and how do I tell from the terminal that it worked?**

It publishes to the MCP Registry at `https://registry.modelcontextprotocol.io`, and the CLI prints that address as it starts. A successful run looks like this:

```text
Publishing to https://registry.modelcontextprotocol.io...
✓ Successfully published
✓ Server io.github.my-username/weather version 1.0.1
```

The line "✓ Successfully published" is your confirmation, and the line after it reports the server name and the version. In this example they are `io.github.my-username/weather` and `1.0.1`, the same values as the `name` and `version` fields in that project's `server.json`, the metadata file being published. The MCP Registry is in preview, and data resets may occur before general availability.